How long should the supervisor wait before killing it? Dele, a site reliability engineer, has been guessing at that number for the processes that run his company's Claude coding sessions on its own servers.

Those processes are runners in a Claude Code self-hosted environment, a public beta on Team and Enterprise plans, and each one gives him the answer. At startup, a runner logs how long it can need after `SIGTERM` to shut its sessions down cleanly. At default settings the line reads:

```
This runner needs up to 80s
```

The value Dele was guessing is the stop timeout: how long the process supervisor waits after `SIGTERM` before it kills the runner. He should set it to at least the logged time, through `terminationGracePeriodSeconds` on Kubernetes or `stop_grace_period` on Docker Compose. The standard recipes use 90 seconds, which clears the default 80.